**Stream spans that never end, or end as UNSET**

An OpenTelemetry span for a streamed Claude request that stays open points to code that quit reading the response early without closing the stream. A related sign is a finished `anthropic.messages.create` span marked UNSET instead of OK, which is the status the Claude Python SDK gives a stream that was closed before its end. Any code path that leaves the read loop early has to close the stream, and opening it as a context manager handles that:

```python
with client.messages.stream(
    model="claude-sonnet-5-5",
    max_tokens=200,
    messages=[{"role": "user", "content": "Why is the sky blue?"}],
) as stream:
    for text in stream.text_stream:
        break
```

This SDK tracing is a beta feature.